Devraj has always run Claude Code with `ANTHROPIC_API_KEY` set in his shell. He assumes that work sent off his machine with `--cloud` will run on that same key. Then an error ends with a sentence he doesn't follow: `Cloud sessions use your claude.ai login.`

The sentence corrects his assumption. Claude Code cloud sessions run on the claude.ai login, not on a credential such as an API key that the local session is using. These are two separate identities, and the organization that issued the key can differ from the one his login belongs to.

The sentence appears in a policy denial that names the credential, and it can appear in a `Cloud sessions aren't available:` message when the API didn't accept the key. That second message says to unset the key, or run in a shell without it.